# Checklist before attaching a managed policy on Claude Platform on AWS

AWS IAM governs access to Claude Platform on AWS, with each API route tied to an action under the service prefix `aws-external-anthropic`. Managed policies package the common access patterns. Work through these checks before attaching one.

1. **Identify the workspace.** The service's resource type is `workspace`, and its ARN takes this form:

   ```text
   arn:aws:aws-external-anthropic:{region}:{account-id}:workspace/{workspace-id}
   ```

   Copy `{workspace-id}` from the `anthropic-workspace-id` header your client sends, since both hold the same `wrkspc_...` ID. Set `{region}` to the workspace's bound region, as that segment is never blank.

2. **Understand the verb boundary.** Actions are named `VerbNoun`, and the verbs are disciplined so that `Get*` and `List*` stay read-only.

3. **See whether the policy has `Get*`.** `AnthropicReadOnlyAccess`, `AnthropicInferenceAccess` and `AnthropicLimitedAccess` all do. The wildcard takes in `GetBatchInference`, which downloads batch results, and `GetSession`, which reads conversation history.

4. **Note explicit grants.** `AnthropicSelfHostedEnvironmentAccess` lists `GetSession` directly.

5. **Count downloads as reads.** A read-only principal can fetch content as well as descriptions. `GetFile` authorizes `GET /v1/files/{id}` and `GET /v1/files/{id}/content`. `GetSkill` authorizes skill and version metadata plus `GET /v1/skills/{id}/versions/{version}/content`.

6. **Compare with the role's purpose.** A dashboard that only shows which files and skills exist calls `GET /v1/files` and `GET /v1/skills`, which map to `List` actions, so read-only access gives it more than it uses.